At an engineering firm, Claude Desktop runs as a third-party (3P) deployment that reaches models through a gateway. Staff sign in with the firm's identity provider in a browser window and get refused, because a Conditional Access policy demands a managed device.

The identity administrator needs one of two keys that Claude Desktop v1.25927.0 (2026-08-04) added for third-party deployments. `inferenceGatewayOidcAuthFlow` covers gateway credentials, and `inferenceVertexWorkforceAuthFlow` covers Vertex workforce-identity credentials. Each chooses where identity-provider sign-in runs: in the system browser, which is the default, or through the operating system's Microsoft account broker on Windows and macOS. Broker sign-in can satisfy Conditional Access policies that require a managed device. This firm uses a gateway, so the administrator selects the broker with `inferenceGatewayOidcAuthFlow`; a team on Vertex workforce identity would use the other key.